An agronomy startup's crop-advice bot keeps its retained Claude data under the company's own encryption key. Its developer wants to know if any message ever leaves that key's protection and starts sketching a second integration to watch for it.

No second integration is needed. With customer-managed encryption keys (CMEK) and Access Transparency, content that Anthropic preserves for safety reasons is re-encrypted outside the customer's key, and a separate `cmek_preserve` event records this. It arrives on the same Compliance API Activity Feed as the `anthropic_access` events that log human views. Only the filter changes:

```bash
curl --fail-with-body -sS -G \
  "https://api.anthropic.com/v1/compliance/activities" \
  --data-urlencode "activity_types[]=cmek_preserve" \
  --data-urlencode "limit=50" \
  -H "x-api-key: $ANTHROPIC_COMPLIANCE_ACCESS_KEY" \
  -H "anthropic-version: 2026-10-21"
```

Preservation is rare, and all other retained content stays under the customer's key. In these events, `accessed_at` records when the content was preserved.